Right after a Claude Code update on Windows, a `claude` command that stops working is repaired by restoring `claude.exe` from its backup. The messages that signal this are `'claude' is not recognized` and `Couldn't start C:\Users\you\.local\bin\claude.exe`. Without a recent update, the second message should be handled by applying the fix it states. A separate question is whether Claude Code is installed at all, and it needs checking when `where.exe claude` returns `INFO: Could not find files for the given pattern(s).`